**Q: Our eval has Claude write small web pages, and I'd love to see them rendered on my custom hillclimb review page. Can I use an iframe with allow-scripts so they work properly?**

An iframe is right, but that flag isn't. On a page you build beyond the hillclimb builder's `report.html`, HTML written by the model may appear only inside an `<iframe>` with a `sandbox` attribute that contains no `allow-` flags at all. Put the HTML in the iframe's `srcdoc` attribute, and escape it with the same function you use for any other attribute value.

For model output of `<h1>Hello</h1>`, the result looks like this:

```html
<iframe sandbox="" srcdoc="&lt;h1&gt;Hello&lt;/h1&gt;"></iframe>
```

Never insert the model's HTML directly into the page itself.